**How do I take back a Claude plugin I shared with a coworker?**

*I gave my plugin to someone in our Team organization on claude.ai, and they've moved to another project. Can I cut off their access?*

Yes, and you do it from the same dialog you used to share. Open your plugin in claude.ai or the Claude desktop app, select **Share** again, and remove your coworker from the list of people with access. Once they're off that list, the plugin stops loading for them. A shared plugin stays in someone's list only for as long as you share it. The steps are the same on Team and Enterprise plans.